Priya, product counsel at a mid-size software company, set up her legal assistant months ago through a long interview. Now her general counsel has left, and she only needs to swap one name in the escalation chain. She does not want to answer every setup question again or open a config file.

The customize skill of the product-legal (Product Counsel) plugin, in Anthropic's GitHub repository anthropics/claude-for-legal, covers this case. She types:

```
/product-legal:customize
```

The skill changes one thing in her product counsel practice profile without re-running the whole cold-start interview, the plugin's first-run setup, and without hand-editing YAML. Escalation contacts are among the things it adjusts, along with risk calibration, the launch review framework, marketing claims posture and matter workspace paths.